Longer turns are the default on Claude Fable 5, and they rank among the largest shifts teams encounter while adjusting to the model. At higher effort settings (effort controls the trade-off between intelligence, latency, and cost), a single request on a hard task can run for many minutes. That is especially likely when the task involves gathering context, building, and self-verifying. Autonomous runs can go further and extend for hours.